Automatic context compaction in the Claude Agent Python SDK, set by `compaction_control`, has the model summarize the conversation once token usage exceeds a threshold and then continues from that summary alone. Multi-phase workflows are an ideal match, according to the Claude Cookbook tutorial published November 24, 2025, where each phase can summarize its progress before moving on. Structuring a task so that phases build on summaries rather than raw details also reduces the harm from information loss. For Opus 4.6, the tutorial recommends server-side compaction over this SDK-based version.